A bootcamp graduate in her first developer job hears teammates talk about a feature that seems to guess their next edits. She wants to know what it is called and what it does.

They mean Tab, one of the earliest features of Cursor, the AI coding platform. Cursor co-founder Michael Truell described it in a Q&A with Anthropic as a feature "which predicts the next set of things a programmer is going to do across a codebase." The prediction therefore reaches across the project's code as a whole. Truell brought Tab up while discussing which of Anthropic's API features had mattered to Cursor. He said that having access to fast versions of Anthropic models has been big for making coding agents useful, and he cited Tab as a feature where that access was important.